Logging each raw event of a streamed Claude response from async Python means awaiting the request and then iterating with `async for`. The Anthropic Python SDK streams with Server-Sent Events (SSE), and the synchronous `Anthropic` client does the same job without `await` and with an ordinary `for`. On either client, the switch that turns streaming on in `messages.create` is `stream=True`.

```python
import asyncio
from anthropic import AsyncAnthropic

client = AsyncAnthropic()


async def main() -> None:
    stream = await client.messages.create(
        max_tokens=1024,
        messages=[{"role": "user", "content": "Tell me a short story."}],
        model="claude-opus-5-6",
        stream=True,
    )
    async for event in stream:
        print(event.type)


asyncio.run(main())
```